**Worked example: a draft bibliography and the OpenAlex plugin**

Suppose a graduate student has drafted a review article on coral reef restoration and has added the OpenAlex plugin from the Claude marketplace. The plugin's listing calls OpenAlex "the free and open index of the world's scholarly research," and the plugin lets Claude search it. Its skills teach Claude to check reference lists, find literature on a topic, and map who works on a field.

The student begins by pasting the article's bibliography into the conversation. A pasted bibliography is one of the cases that the plugin's check-references skill is meant for, as are pasted citations. The skill checks the entries against OpenAlex and flags any that don't exist, any that don't match, and any that were retracted. The student then knows which entries need another look.

Next the student asks for prior work on reef restoration to fill gaps in the review. A request for prior work matches the literature-search skill, which is also intended for requests for papers, studies, evidence or a reading list. It finds scholarly papers on the topic through OpenAlex and reports them with the exact query behind them.

For the introduction, the student asks who publishes most on the subject. That question suits the research-landscape skill, which uses OpenAlex to identify the leading authors, institutions, countries, journals and funders for a research topic and to show how output has grown.